A translation service handles book-length manuscripts on queue workers that restart often. After each restart, a half-finished job begins again from page one. Resumable Messages, a beta feature of the Claude API, let a paused turn finish in a later request, as long as the service has saved what that request needs. After every paused response, the worker should store:

- the request itself
- the complete blocks collected from `content`
- the latest `container` ID, if a response returned one
- the last token, from `stop_details.resumption`, which expires after 24 hours

Any incomplete text is worth saving as well, in case the job has to continue without a token. To resume, the worker puts the complete blocks in one `assistant` message at the end of `messages`, sets `resumption.token`, includes the container ID if it has one, and sends the request again.